**I'm writing alerts for our Claude Enterprise MCP tunnel. Should `relay disconnected, reconnecting` page someone? And what is `relay`?**

`relay` is the name that the tunnel client's log uses for Anthropic's tunnel endpoints. The line alone shouldn't page anyone. Anthropic can close a connection at any time, for example during its own deployments. The tunnel client then reconnects without help, and new requests go over another open connection.

Alert on these conditions instead:

* The `attempt` value keeps rising.
* All connections stay down for more than 1 minute.
* A pod stops being Ready.

When one of them occurs, troubleshoot the connection: run the tunnel client's `doctor` command and fix the check that fails.